**Decision guide: `mcp-inspector --cli` or `mcpdo`?**

The `@modelcontextprotocol/inspector` package gives you two ways to talk to a Model Context Protocol (MCP) server from a terminal. They differ mainly in how long a connection lives.

`mcp-inspector --cli` is a one-shot client. Each run connects, executes a single `--method` and disconnects, and nothing carries over to the next run. `mcpdo`, which is experimental, is a second bin in the same package. It connects to a server once and leaves the connection open, so that commands from any shell can reuse it, much as `ssh-agent` keeps keys loaded.

Pick `mcp-inspector --cli` when:

- a CI job needs to assert something about a server;
- you want one JSON blob per run and no leftover state.

Pick `mcpdo` when:

- you are exploring a server and expect to issue many commands;
- an agent needs to use the server's tools repeatedly;
- the work is a multi-step flow over one session, such as tasks, subscriptions or elicitation (a question from the server that waits for an answer);
- you want to load-test a tool over an open connection, which `mcpdo tools/call --load` does.

Choosing `mcpdo` does not add a service for you to manage. Its named connections are held by a local background daemon, `mcpdod`. `mcpdo` launches that daemon when it is needed and stops it once the last connection has closed, so you never start `mcpdod` yourself.